The `auto` permission policy in Claude Managed Agents (beta) allows a tool call to pause until the developer approves it. An application whose agent uses this policy responds to such pauses in the loop where it streams the session's events. In the Anthropic Rust SDK, the policy is expressed as `BetaManagedAgentsPermissionPolicy::auto()` and can be set as the agent toolset's default.